**Why `closed` egress wants a hard-coded IP**

*Hard-coding addresses in Kubernetes feels wrong. Can't self-hosted Claude Managed Agents sandboxes in `closed` mode just use the Service name?*

They can't resolve it, because a `closed` sandbox has no DNS. You supply the server's name and IP address together under `closed.hosts`. Once the server is installed, print its address:

```bash
kubectl -n cma-server get svc cma-server -o jsonpath='{.spec.clusterIP}'
```

Then replace the whole `egress` block in `cma-values.yaml`, using that address:

```yaml
egress:
  mode: closed
  closed:
    hosts:
      - name: cma-server.cma-server.svc
        address: 10.96.0.20   # your server's address
  cmaServer:
    pods:
      namespace: cma-server
      matchLabels:
        anthropic.com/role: server
    port: 8400
```

If your server values file has `earlierNames: true`, use the Service name `cma-onprem` in the command and the `name` value. Applying this change to an existing install permanently deletes every session's `/workspace` files.